"I set a token limit, so why did the turn keep going?" is a natural question from a developer whose Claude agent thinks between tool calls. On the Claude API, each returned tool result triggers a new request within the same assistant turn, and the limit in question, `max_tokens`, is applied to each request on its own. It was never a bound on the turn. For something that spans the turn, the developer gives Claude a target through a task budget.